An elementary principal hears that a tutoring product is built with AI and asks whether anything machine-generated could land in front of a six-year-old unchecked. For Super Teacher, an AI tutoring platform for elementary schools that builds with Claude, the safety bar was that no code or content reach children without explicit human review and approval. That rule shaped what the team was looking for: a way to rapidly produce engaging lessons and interactive games while keeping the standard intact. In Anthropic's case study, founder Tim Novikoff put it directly: "No code goes into production without explicit human review and approval." In practice, engineers review Claude's code before deployment, and experienced teachers rework its lesson drafts.